**Claude in Chrome stops while Claude Desktop otherwise works**

A partial failure, where Claude in Chrome is broken but the rest of the Claude Desktop app runs normally, matches a proxy problem in organizations that have IP allowlisting enabled for Claude. Anthropic applies the allowlist to the address that a connection arrives from. If the proxy's outgoing address for `bridge.claudeusercontent.com` isn't on that allowlist, features that connect through the bridge fail, Claude in Chrome among them. Routing that host through the same proxy egress as `claude.ai` and `api.anthropic.com` is the recommended setup.